To see what a cloud session did on the network after a Claude Enterprise chat continued there, examine its tool calls and their results. In Get chat messages, these appear in each message's `content` as `tool_use` and `tool_result` blocks. Returned tool calls and results are the only view of network activity, because a list of attempted connections is not offered by any Compliance API endpoint.